**I assumed that listing a Claude Tag Bundle's targets tells me everywhere it's attached. Can I use that as a pre-check before edits?**

Not reliably. A Bundle target records one Bundle attached to one Slack channel or Slack workspace. Most unsupported attachments, such as one to a project or to a whole Enterprise Grid, have no Bundle target, so the list might not show them.

A pre-check built on targets can therefore pass for a Bundle that the Claude Tag API (beta, Claude Enterprise organizations only) won't let you change. Handle the error on the write as well: for a Bundle with an unsupported attachment, any content change other than deleting credentials returns `400` with `bundle_attachment_not_supported`, and the edit has to be made in claude.ai.